# Where a tool's contract is written

A tool definition for the Claude API can carry its rules in prose, in a schema, or in a type that Anthropic defines. Anthropic's Python orchestration mode example, an agent on `claude-opus-5-6` that fans work out to parallel subagents, contains a case of each.

**Mostly prose: `Workflow`.** The fan-out tool accepts only `subtasks`, a required array of strings described as "Independent subtask prompts to run as parallel agents". Its behavioral rules sit in the `description`, which opens with a statement of purpose and continues under four labels: Opt-in, Quality patterns, Granularity and Standing consent.

**Mostly schema: `report_findings`.** Subagents use this tool so that their results return as structured JSON instead of prose. The top-level object requires `summary`, a string holding two or three sentences of synthesis, and `findings`, an array of objects. Inside each object, severity is limited to four values:

```python
"severity": {
    "type": "string",
    "enum": ["high", "medium", "low", "info"],
},
```

The short description adds the timing rule, which the schema leaves out: "Call this exactly once, when you are done investigating; it ends your task."

**Defined by Anthropic: bash.** The third declaration has neither a `description` nor an `input_schema`:

```python
BASH_TOOL = {"type": "bash_20250124", "name": "bash"}
```

Because the tool is Anthropic-defined, a type and a name are all that the example supplies. Execution still falls to the application. The example runs each command on the local machine without a sandbox, with the same permissions as the process that launched it.